"request blocked: this credential lists allowed API paths, and this path is not under one of them or could not be read safely" is an HTTP 403 reason in Claude Tag's federated agent access. It applies to an authorization server connection that has **Allowed API paths**, and it has two possible meanings. Either the path of Claude's request isn't under any listed path, or the path contains something that **Allowed API paths** can't contain.